**Listing organization members with the Claude API**

An organization on the Claude Platform has members, and the Claude API exposes them through the List Users endpoint, `GET /v1/organizations/users`. The endpoint belongs to the beta group of organization endpoints in the API reference. A call with no parameters returns the first page of members:

```bash
curl https://api.anthropic.com/v1/organizations/users \
    -H 'anthropic-version: 2026-10-21' \
    -H "Authorization: Bearer $ANTHROPIC_API_KEY"
```

The API key travels as a bearer token in the `Authorization` header. The `anthropic-version` header appears in the example, but this endpoint treats it as optional.

Five query parameters shape the result, and none of them is required. Two are pagination cursors (`after_id` and `before_id`), two are filters (`email` and `roles[]`), and one, `limit`, controls page size.

The response wraps the members in a small envelope. Its `data` field is an array of `BetaOrganizationUser` objects. Beside it sit `first_id` and `last_id`, each a string or null, and `has_more`, a boolean that reports whether further results exist in the direction the request was paging.

Every `BetaOrganizationUser` carries six fields:

- `type`, which is always `"user"`
- `id`, an identifier such as `user_01WxYzAbCdEfGhJkMnPqRsTu`
- `added_at`, an RFC 3339 datetime recording when the person joined the organization
- `email`, the member's email address
- `name`, the member's name
- `role`, the member's organization role

A client that needs a roster of names and join dates can therefore build it from `data` alone, using the envelope fields only to decide whether another request is needed.